A prefix-check recovery performed by a gateway, proxy or library fixes one Claude API request, while the caller's history still holds the change. The prefix check applies on Claude models with preserved thinking, and a request fails it when an altered system prompt, tool list or earlier message has invalidated later thinking. Code that steps in and recovers for the caller should tell the caller it did so. It should also avoid hiding the 400 error that the failure can produce.